A local MCP server that needs environment variables can receive them during an evaluation through `-e KEY=VALUE` flags, one flag per variable. In the command below, `-t stdio` picks the transport, `-c python` is the command that runs the server, and `-a my_mcp_server.py` is its argument:

```bash
python scripts/evaluation.py \
  -t stdio \
  -c python \
  -a my_mcp_server.py \
  -e API_KEY=abc123 \
  -e DEBUG=true \
  evaluation.xml
```

Dropping the two `-e` lines gives the basic form. The script being run is the evaluation harness of Anthropic's mcp-builder skill, which starts the stdio server automatically.